**Q: I asked Claude in our team's Slack channel to work on a repo, and the session failed to start with a message saying that repository isn't available. The repo definitely exists. What's going on?**

The repository isn't granted for that channel. In Claude Tag, a session-start failure that names a specific repository as not available or not configured points to that missing grant. An admin can open the channel from the **Channels** tab under **Claude's access** at `claude.ai/admin-settings/claude-tag` and check whether the repository is in the channel's **Claude's access** table. After it is granted, test in a new thread. If it still fails, check that the GitHub App installation covers the repository, since the app's repository selection is upstream of the grant.